To swap the encryption key or storage bucket for one region of a Google Cloud project without disturbing the others, an organization sends only the part that should change. Omitted controls and omitted regions stay as they are. The same call also turns a data control on or off for the project. In the Claude API, this is the beta Update Google-Managed Project Data Controls endpoint:

```
POST /v1/organizations/providers/google/projects/{project_number}/data_controls
```